# Worked example: a container dashboard with the Better Stack plugin

Suppose a user of the Better Stack plugin for Claude writes: "Create a Better Stack dashboard with several charts showing resource use for my hosts and containers." The data comes from a Better Stack Collector source, meaning one whose Platform in the source tool is "Collector". Four of the plugin's skills, which are guides and references loaded for particular tasks, apply to this request.

**The overall task.** The request asks for a dashboard and for more than one chart. Either condition matches dashboard-builder, the plugin's guide to building Better Stack dashboards.

**The queries.** Since the data comes from a Collector source, collector-queries is relevant. The marketplace listing describes its contents as "proven metrics queries". The host charts draw on its per-host `node_*` metrics, and the container charts draw on `container_resources_*`, which it covers per container and per service.

**The charts.** Timing matters for chart-generation. Its description places it after the queries have been built with the query skills and right before the charts are created. It is presented as a complete reference for chart types, units and settings on Better Stack dashboards.

**The appearance.** If the user then asks for a different series order, a custom unit or an adjusted y-axis, chart-styling is the matching reference. It covers styling and advanced settings, including series colors and order, y-axis tuning, custom units, gauge bounds, heatmap color categories and the coloring thresholds of number charts.